A help desk technician gets a ticket: a developer on Claude Code v2.1.242 or later wants to log in with a Claude Console account and no API key, but `/login` never offers that choice.

Claude Code doesn't show the keyless option, **Sign in with your Console account**, in these cases:

- It runs against a cloud provider, such as Amazon Bedrock, Google Cloud's Agent Platform, Microsoft Foundry, or Claude Platform on AWS.
- Any settings file sets `forceLoginOrgUUID`, or sets `forceLoginMethod` to `"claudeai"`.
- A managed settings source, such as the managed settings file, an MDM profile, or the cached server-managed settings, exists on the machine but can't be read, and no other managed source supplies a policy.

Terminal sign-ins with `forceLoginMethod` set to `"console"` also hide it, until a retry from the error screen after a failed sign-in. The technician checks each condition in turn.